Where do this assistant's model requests get processed? The maintainer of a library catalog helper realizes she has no fixed answer, because she never chose and a colleague sometimes edits the workspace settings.

In Claude Managed Agents (beta), an agent with no `inference_geo` follows the workspace's default inference geo, read at the time each model request is served. To make the choice part of the agent, she pins it: `model` becomes an object, and `inference_geo` goes beside `id` with the value `"us"` or `"global"`.

```json
{"id": "claude-opus-5-6", "inference_geo": "global"}
```

The field's spelling varies by SDK. Java and PHP use `inferenceGeo`, while C# and Go use `InferenceGeo`. Some models don't support the field, and setting it on one of those returns a 400 error, so she confirms her model's support first.